A founder at a twelve-person startup does most of the hiring himself and tracks it in Greenhouse. Before connecting an assistant, he wants to know which kinds of records it can reach. Is it only a list of applicants, or does it also cover interviews and offers?

The Greenhouse connector for Claude, listed in the Claude marketplace, covers candidates, applications, jobs, interviews, scorecards, offers and more. For these records, the listing names three kinds of work: search, analyze and update, all requested in plain language. The founder could therefore look up an applicant, ask about interview scorecards, and change an offer through the same connection. The connector is the official Greenhouse MCP server, and he adds it with the listing's "Add to Claude" button.